**Pilot retrospective: why our invited customers saw no Claude login**

*Summary.* Our invoicing product piloted signing in with Claude, the beta login option that lets people use their Claude account to sign up for an application. Endpoints, parameters and behavior can change during the beta. Twelve invited customers tried it, and none got through. We found two separate causes.

*What was in place.* We had a Claude Console organization on the first-party Claude API (`api.anthropic.com`), which the feature requires. The product was registered as an OAuth app, we had its client ID, and our connector and website both used that single app as intended.

*What we expected.* A customer adds our connector from its listing or from a suggestion in a chat, and Claude opens a dialog box offering **Continue with Claude**. Our connector's authorization server, the component that handles connector login, signs the customer in with Claude and creates an account. The customer lands back in Claude with the connector connected.

*Cause one: the dialog box never opened.* It is off for a listing until the developer asks Anthropic to turn it on, and we had not asked. Three of the twelve would have missed it regardless: two were on the Claude mobile apps and one is a member of a Claude Enterprise organization, and those groups are among the people who never see it.

*Cause two: website sign-ins did not work either.* A new app begins in testing, where only its test users can sign in. Our customers were not test users. Opening the app to them means publishing it, after which Anthropic reviews it.

*Actions.* Ask Anthropic to turn on the dialog box, publish the app for review, and reschedule the pilot.